**Search results for a US location, from two sites**

To have a `claude-opus-5-6` agent search only `docs.example.com` and `arxiv.org`, with results localized to the US and the `America/Los_Angeles` time zone, describe both wishes in one dictionary. The hosts go in `allowed_domains` and the place goes in `user_location`. Claude Managed Agents (beta header `managed-agents-2026-04-01`) receives the dictionary through the toolset's `configs` when Python code calls `client.beta.agents.create`.

```python
search = {
    "name": "web_search",
    "allowed_domains": ["docs.example.com", "arxiv.org"],
    "user_location": {
        "type": "approximate",
        "country": "US",
        "timezone": "America/Los_Angeles",
    },
}

client = Anthropic()
agent = client.beta.agents.create(
    name="Research Agent",
    model="claude-opus-5-6",
    tools=[{"type": "agent_toolset_20260401", "configs": [search]}],
)
```